You do not write the coordinating program yourself when a job in Claude Managed Agents (beta) is too big for one conversation. Take a review covering hundreds of documents. You describe the work, and the agent on the session's primary thread authors a program that runs other agents and combines their results. That program is a workflow, and the feature that lets the agent write it and start a run of it is dynamic workflows.